**The limits of `AgentToolContext` path confinement**

`AgentToolContext` is the execution context for tool calls in the SDK helpers for Claude Managed Agents self-hosted sandboxes, in beta. Its path confinement comes from the working directory, `allowed_roots` (TypeScript: `allowedRoots`; Go: `AllowedRoots`) and `read_only_roots` (TypeScript: `readOnlyRoots`; Go: `ReadOnlyRoots`). This confinement is a guardrail for the file tools only: `read`, `write`, `edit`, `glob` and `grep`. It is not a sandbox, and it does not constrain the `bash` tool.